Async tools on the Claude Messages API remove a bottleneck that exists when Claude calls a slow tool alongside quick ones. Without the feature, Claude receives no tool results at all until the slow tool returns, and that includes the results of faster tools it called at the same time. With async tools, available on select models such as Claude Opus 5.5, the application answers the slow call right away and sends its outcome later, so the conversation doesn't stall on the slowest tool.